**My "AWS authentication failed" message doesn't offer the usual refresh advice. It talks about the Amazon Bedrock console. What does Claude Code want me to do?**

Enable the model. When Amazon Bedrock's 403 response says you don't have access to the model with the specified model ID, Claude Code swaps the hint in `AWS authentication failed` for one telling you to enable that model for your account and region in the Amazon Bedrock console.

In other 403 cases Claude Code can't separate an expired token from an authorization denial, so the hint covers both refreshing credentials and checking permissions. Here Amazon Bedrock has named the cause, so the hint is specific. Check both parts, the account and the region.